**Q: Hi! Odd one here. When a customer hits refresh during a Zoom co-browsing session it usually picks back up, but for one tester on Safari it never does. Any idea why?**

Check that tester's cookie settings. In the Zoom Cobrowse SDK, reconnection after a page refresh requires third-party cookies, and the fix when it fails is to enable third-party cookies in the browser settings. The `zoom-cobrowse-sdk` skill in the partner-built Zoom plugin for Claude lists three affected scenarios: browser privacy mode, Safari with "Prevent cross-site tracking" enabled, and Chrome with "Block third-party cookies" enabled. On Safari, look first at "Prevent cross-site tracking" and at whether the tester is browsing in privacy mode.